Cyber Verification Program (CVP) approval comes from an application made by a specific Claude organization, and each organization needs its own application. CVP is Anthropic's program for verified security professionals who need adjusted cyber safeguards on Claude. Someone who was approved on the wrong organization has two remedies: apply again from the organization where CVP will actually be used, or ask their Anthropic account team for help.